An archivist's assistant is building a tool to move through long scanned documents on a desktop, and he is unsure which part of the display should move when a request gives no position. The `scroll` action in the computer toolset of the Claude Messages API defines both cases. With a `coordinate` in its `ComputerScrollInput`, it scrolls the screen at that (x, y) pixel coordinate:

```json
{ "scroll_amount": 3, "scroll_direction": "down", "coordinate": [400, 300] }
```

If `coordinate` is omitted, it scrolls at the current cursor position:

```json
{ "scroll_amount": 3, "scroll_direction": "down" }
```

He had also considered paging with the keyboard. The action's description rules that out with a direct warning: "Do NOT use PageUp/PageDown to scroll." Moving through a document belongs to the `scroll` action.